Server-side web search through Apple's Foundation Models framework can be tried from a terminal before any app code exists. On a macOS 27 host, which is a requirement, run the sample command-line target with the `--search` flag, and Claude's chat turn streams out with web search enabled for it. The target is `Examples/ClaudeExample`, a complete program included in the repository of the beta Swift package Claude for Foundation Models.